Multi-turn tool use with Claude on Amazon Bedrock is a conversation pattern in which the application offers Claude tools, which are functions the application can run on Claude's behalf, over several exchanges. Any single response in such a conversation takes one of two forms. Claude may ask for a tool to be called, or it may reply to the question directly. The application cannot assume either form in advance, so its code needs a path for running a requested tool and a separate path for accepting a finished answer.